**The parent-level cost query lumps every child organization into one sum. How do I separate them, or look at only two?**

To separate them, group by `organization_id`, which gives each child organization its own rows. To narrow the report, list child IDs in `organization_ids[]`. An ID that isn't one of the parent's children matches nothing, so a typo just shrinks the result. Only a parent organization's key (a `read:analytics` key created at the parent level) can use these two parameters of the beta Usage and Cost Analytics API. This Python SDK call prints September's cost per child, in cents:

```python
import anthropic

client = anthropic.Anthropic()

rows = client.beta.organization.analytics.cost.list(
    starting_at="2026-09-01T00:00:00Z",
    ending_at="2026-10-01T00:00:00Z",
    group_by=["organization_id"],
    limit=100,
)

for row in rows:
    print(f"{row.group.organization_id}: {row.cost.amount} cents")
```